**`thread_unsupported_request` and `thread_fingerprint_mismatch`**

Both errors are handed straight to your code by the SDK thread helper for message threads (beta). For `thread_unsupported_request`, a creation-time option lets the helper carry on without `thread`:

| Language | Option | Value |
| --- | --- | --- |
| Python | `unsupported_request_behavior` | `continue_unthreaded` |
| TypeScript, PHP | `unsupportedRequestBehavior` | `continue_unthreaded` |
| Java | `unsupportedRequestBehavior` | `CONTINUE_UNTHREADED` |
| Ruby | `unsupported_request_behavior` | `:continue_unthreaded` |
| C# | `UnsupportedRequestBehavior` | `ContinueUnthreaded` |
| Go | `UnsupportedRequestBehavior` | `BetaMessageThreadUnsupportedRequestBehaviorContinueUnthreaded` |